Sample thresholds for evaluating Claude ticket routing cover two metrics. For accuracy, the example is 95 percent out of 100 tests. For cost per classification, the example is a 50 percent reduction on average, across 100 tests, from the current routing method. Both figures are illustrations. With thresholds like these in place, a team can tell at scale, impartially and empirically, which method is best and which changes might be needed to better fit its requirements.